Counting log entries from a request hook can give a higher number than counting API calls in the application. With the Anthropic SDK, this is expected whenever automatic retries occur. The caller waits and sees one result after the final attempt, but underneath, every retry travels through the whole chain of hooks from the start. Anything in that chain that logs or times a request repeats for the retry. The rule behind this is that SDK middleware runs once per attempt to send a request.